`torch.cuda.empty_cache()` is the PyTorch call that the Bio-Research plugin's scvi-tools environment reference uses to clear the GPU cache between models. Two other calls monitor usage: `torch.cuda.memory_allocated()` is printed as allocated memory and `torch.cuda.memory_reserved()` as cached memory, each divided by `1e9` and shown in GB.

```python
import torch

# Clear GPU cache between models
torch.cuda.empty_cache()

# Monitor memory usage
print(f"Allocated: {torch.cuda.memory_allocated() / 1e9:.2f} GB")
print(f"Cached: {torch.cuda.memory_reserved() / 1e9:.2f} GB")
```